Support staff at a Canadian maker of brewery recipe-scaling software know customers by account numbers like `acct-7720`. The developer wants that number on the record Anthropic keeps for each brewery, and she is unsure whose location belongs there, since many breweries are American.

That record is a Claude Platform user profile, which identifies one end customer's Claude API traffic. Two optional fields in `external_user_details` fit. `reference_id` takes your own stable identifier for the end customer, and it doesn't have to be unique. `country` is the end customer's country, not yours. For a brewery in the United States, in the Python SDK:

```python
client = anthropic.Anthropic()

profile = client.user_profiles.create(
    external_user_details={"reference_id": "acct-7720", "country": "US"},
)
```

A matching `reference_id` doesn't prevent duplicates, because each `POST /v1/user_profiles` call creates a new profile. She stores the returned `uprof_` ID and sends that on requests.